Two exits and four checks shape a Ruby loop that caches tool output under the Claude SDK's beta tool runner. It exits on an empty `runner.next_message` or on a `stop_reason` other than `:tool_use`. Before writing anything, it checks that the newest message is present, comes from the user role, has an array as content, and that the block is a tool result. Only then does it set `block[:cache_control]`.

```ruby
loop do
  message = runner.next_message
  break unless message

  last = runner.params[:messages].last
  if last && last[:role] == :user && last[:content].is_a?(Array)
    last[:content].each do |block|
      block[:cache_control] = {type: "ephemeral"} if block[:type] == :tool_result
    end
  end

  break if message.stop_reason != :tool_use
end
```